An identity engineer at a freight-booking platform set up a realm at `https://keycloak.example.com/realms/tickets`. She wants evidence that the address she entered on the client's **Advanced** tab actually affects whether agents' requests are accepted.

Her self-hosted Claude Managed Agents deployment signs workload authorization grants, and Keycloak accepts them through the deployment's client. That client has a **Custom audience mapping** from the deployment's identity provider to the realm's issuer URL. To test it, change the mapping's value, start a new session for the test agent with a vault credential that has every scope, and have the agent call an MCP tool. The session's deployment log must have an `answer` of `invalid_grant`.

Next, restore the realm's issuer URL and repeat the call in a new session, where it must work. Any agent can be stopped by this change, so run it while none is working.